**Q: Am I right that typing a full question into Slack search is the better choice when I can't remember the actual words people used?**

Yes, that matches the advice in the slack-search skill of the partner-built Slack plugin in anthropics/knowledge-work-plugins. The skill distinguishes two search modes. Natural language questions, such as "What is the deadline for project X?", are best for fuzzy, conceptual searches where the exact keywords are unknown. Keyword search is best for finding specific, exact content, and the skill's example covers the same subject with bare terms:

```
project X deadline
```